Step 5 of the `rfq-to-quote` skill in Claude for Manufacturing returns a provisional bid/no-bid with its reasoning and the specific unanswered questions that would change it. The call is given per line as well as overall, and an RFQ (request for quote) whose lines deserve different answers is marked `partial`. The estimator confirms or declines at Gate 2, the second approval gate. Step 5 never waits for answers, because most RFQs arrive with at least one gap and blocking would stall the chain on nearly all of them.